A team building a coding assistant for a data-science notebook product lets Claude run test commands on a build machine. When a command crashes, their handler returns an empty string, so nothing in the conversation says that anything went wrong.

The assistant uses the bash tool (`bash_20250124`) on the Claude API. It is a client tool: Claude asks for a command in a `tool_use` block, the application runs it, and the application answers with a `tool_result` block. That same block is the channel for reporting trouble. When a command fails or the bash session breaks, put the error message in the result's `content` and set `is_error` to `true`. The flag marks the tool call as failed, and the text tells Claude what occurred. In Python:

```python
tool_results.append({
    "type": "tool_result",
    "tool_use_id": content.id,
    "content": error_message,
    "is_error": True,
})
```

Here `content` is the `tool_use` block from Claude's response.